**Q: Is there a way to work on ServiceNow apps from inside Claude?**

Yes. The Claude marketplace lists a plugin called ServiceNow SDK, at claude.com/marketplace/plugins/servicenow-sdk. Its listing says that it lets you create, edit, and deploy ServiceNow applications with the Fluent SDK through Claude. That covers three stages of the work: starting a new application, changing an existing one, and deploying it. The listing page has an "Add to Claude" link for adding the plugin. The plugin includes a skill named now-sdk, which is meant to be used whenever you mention fluent, ServiceNow, or the now-sdk.